Given a `wss://` address for a Model Context Protocol (MCP) server, you describe the server to Claude Code in JSON, since the `--transport` flag has no `ws` value. Credentials can travel only in headers, as a fixed token under `headers` or as one that `headersHelper` produces when the connection is made. The JSON goes into `.mcp.json` or to `claude mcp add-json`, with the WebSocket type written as `"type":"ws"`:

```bash
claude mcp add-json socket-server \
  '{"type":"ws","url":"wss://mcp.example.com/socket","headers":{"Authorization":"Bearer YOUR_TOKEN"}}'
```